A developer on a recipe app removes an outdated `description` line from a memory store file and wants to know whether the live resource loses it as well. She also worries that settings she never wrote down will be reset.

`ant apply`, the CLI command (version 1.30.0 or later) that updates Claude API resources from files, distinguishes three cases:

- A field that was in the file and has been deleted gets cleared on the resource, provided the API permits clearing it.
- A deleted field that the API can't clear retains its current value.
- A field that was never set in the file also retains its current value.

To see what will happen to her memory store, she can print the detailed plan, which has a field-by-field diff of each update and changes nothing:

```bash
ant apply --dry-run
```